Six different handlers in a marathon-training app call Claude, and each has its own pasted copy of the model name and coaching instructions. The copies have drifted apart, so the coach's tone changes in the middle of a chat.

A small `ConversationManager` class around the Anthropic Python SDK fixes this. The constructor takes the model and the system prompt (the standing instructions) once. Every call passes them as `model=self.model` and `system=self.system`, and only `self.messages` grows from turn to turn.

```python
class ConversationManager:
    def __init__(self, client: anthropic.Anthropic, model: str, system: str = None):
        self.client = client
        self.model = model
        self.system = system
        self.messages = []

    def send(self, user_message: str, **kwargs) -> str:
        self.messages.append({"role": "user", "content": user_message})
        response = self.client.messages.create(
            model=self.model,
            max_tokens=kwargs.get("max_tokens", 16000),
            system=self.system,
            messages=self.messages,
            **kwargs
        )
        reply = next((b.text for b in response.content if b.type == "text"), "")
        self.messages.append({"role": "assistant", "content": reply})
        return reply
```